**Platform ticket: Claude API access for one inference worker**

*Request.* The workload with SPIFFE ID `spiffe://prod.example.com/ns/inference/sa/worker` needs Claude API access through Workload Identity Federation. It is written in Python, and a spiffe-helper sidecar writes its signed identity token, the JWT-SVID, to a file. Other workloads under `ns/inference` should not share its Anthropic service account.

*Platform team's task.* Go to `platform.claude.com/keys/workload-identity` in the Claude Console, click **Connect workload** and choose **Custom OIDC**. The wizard covers the federation issuer, the service account and the federation rule. Sending the same values to the Admin API is an alternative. Use this rule:

```json
{
  "name": "spire-inference-worker",
  "issuer_id": "fdis_...",
  "match": {
    "subject_prefix": "spiffe://prod.example.com/ns/inference/sa/worker",
    "audience": "https://api.anthropic.com"
  },
  "target": { "type": "service_account", "service_account_id": "svac_..." },
  "workspace_id": "wrkspc_...",
  "oauth_scope": "workspace:developer",
  "token_lifetime_seconds": 600
}
```

`subject_prefix` is compared with the token's `sub` claim as opaque text, and `audience` must match the `aud` that spiffe-helper requests. The exact ID is deliberate. The trailing-`*` form `spiffe://prod.example.com/ns/inference/*` is valid, but it suits only a path where all registered workloads map to one service account. A more complex pattern would call for a Common Expression Language (CEL) `condition`.

*Application team's task.* Set five environment variables on the workload:

- `ANTHROPIC_FEDERATION_RULE_ID`, to the new rule's `fdrl_...` ID
- `ANTHROPIC_IDENTITY_TOKEN_FILE`, to `/var/run/secrets/anthropic.com/token`
- `ANTHROPIC_ORGANIZATION_ID`
- `ANTHROPIC_SERVICE_ACCOUNT_ID`
- `ANTHROPIC_WORKSPACE_ID`

The Anthropic Python SDK reads all five when the code runs `client = anthropic.Anthropic()` with no arguments.